**Making sure chains have baseline tasks**

Before two subagents are merged, each chain they take part in has to be covered by a baseline task, one that runs the chain from start to finish and grades how it ends. To find those chains, Claude is told to run a command once for each of the two agents, passing the router to `--exclude` and the agent to `--agent`:

```bash
python3 <skill folder>/scripts/chain_coverage.py <traces file> .claude/hillclimb/<flow> baseline --exclude <router> --agent <name>
```

That script, `chain_coverage.py`, opens step 2, "Merge two subagents", of Anthropic's single-agent-loop-kit.